`description` is the frontmatter field that controls triggering for an Agent Skill, a package of instructions and resources that extends Claude. On a supported model such as `claude-opus-5-6`, Claude weighs a request against this text to decide if the Skill should be triggered. The field has two jobs as a result. It must state the Skill's function, and it must state the circumstances that call for it. An author who covers only one of these has written an incomplete `description`.